`kms:GenerateDataKey` and `kms:Decrypt` on the bucket's key, plus `s3:PutObject` on `review-responses/*`, are the extra permissions a customer's user needs, on top of read access, to write review responses in an Enterprise Frontier Safeguards (EFS) bucket. Each response is written under `review-responses/` with the bucket's default encryption. A response encrypted under another KMS key is unreadable to Anthropic. The roles that Anthropic assumes can read responses, yet none of them can write, change or delete one.